An interest group in the Model Context Protocol (MCP) community can help frame a problem, but a working group sponsors the Specification Enhancement Proposal (SEP). If an interest group covers an area and no working group does, the interest group can start a working group for the idea through the forming-a-group process, and that new group becomes the sponsor. If neither kind of group covers the area, the proposer proposes a new working group through the same process. A thread in `#general` on Discord can help find people to join.